Priya runs a nightly job that pushes her company's Claude Desktop settings from a Git repository. One morning the log shows the push was rejected, and she fears half of the change went live. She starts drafting a rollback script.

She doesn't need it. Her job writes the Enterprise Admin Console configuration through the Admin API, by sending a `POST` to `https://api.anthropic.com/v1/organizations/desktop_config`. The status in her log is `400`, which means the server refused the document. Nothing is stored when that happens, so the previously saved configuration is unchanged.

The fix belongs in the document itself. The error message names the field and the rule it broke, so Priya corrects that field and sends the write again with `config`, `status`, and `group_settings` all included, since each write replaces the whole document.